**Is Claude's advisor tool limited to Sonnet and Opus?**

*Every sample I've seen uses those two families.*

Five families are supported by the advisor tool (beta), in which an executor model does the task and consults an advisor model for guidance:

- **Fable:** `claude-fable-5-2`, `claude-fable-5-1`, `claude-fable-5`
- **Mythos:** `claude-mythos-5-2`, `claude-mythos-5-1`, `claude-mythos-5`, `claude-mythos-preview`
- **Opus:** `claude-opus-5-6`, `claude-opus-5-5`, `claude-opus-5`, `claude-opus-4-8`, `claude-opus-4-7`, `claude-opus-4-6`
- **Sonnet:** `claude-sonnet-5-6`, `claude-sonnet-5-5`, `claude-sonnet-5`, `claude-sonnet-4-6`
- **Haiku:** `claude-haiku-5-5`, `claude-haiku-4-5-20251001`

Appearing on this list doesn't mean that any two models can be combined. The executor and advisor that you pick must form a valid pair, such as `claude-sonnet-5` as executor with `claude-opus-5-6` as advisor.